Roughly 2,500 pages spread across about 60 PDFs, on a site that answers the command-line client curl with 403 (forbidden) responses: that is how the fraud-detection skill's checklist, `state-policy/STATES.md` in Anthropic's anthropics/healthcare repository, summarizes one state's Medicaid policy. The state is New York, and the documents are its Medicaid guidance hosted on health.ny.gov.